A developer assembling raw Messages API requests to Claude will find no field that caps an agent's loop, intercepts a tool result or denies a call mid-loop. Those controls exist one layer up, in the SDK code that runs the loop. They are the hooks of the beta tool runner: `max_iterations` for the cap, `generate_tool_call_response()` / `generateToolResponse()` for inspecting results, and, in some SDKs, the take-over, where you send the assistant message and a `tool_result` for every call yourself.